**Two ways to build on an MCP connection in Claude Code**

To have Slack notified whenever Claude changes critical files, set up a post-edit hook that reaches the outside service by way of MCP, the protocol connecting Claude to external services. That arrangement is the Hook + MCP pattern. A different goal is helping Claude work effectively with a service it is already connected to, such as knowing a database's schema and the query patterns you use. There, MCP supplies the access and a skill supplies the know-how, a combination Claude Code users can think of as Skill + MCP.